**`/add-dir` in the Claude Code command menu**

`/add-dir` is highlighted in the Claude Code `/` command menu even when you leave its hyphen out. Typing this is enough:

```
/adddir
```

Claude Code ignores the `:`, `_`, and `-` separators when it compares your letters with command names and aliases, so `adddir` counts as a match for `add-dir`. With the suggestion highlighted, pressing `Enter` runs `/add-dir`. The rule that makes this work requires Claude Code v2.1.236 or later.